**Our customer is bringing their own bucket for Enterprise Frontier Safeguards. Do they also have to create an encryption key?**

No. When a platform built on Claude Platform connects a bucket held by one of its customers under Enterprise Frontier Safeguards (EFS), a customer-owned encryption key is an optional extra. You can connect the bucket and link a workspace without one.

If the customer does want a key, two points matter. The key is separate from the bucket's key, so one does not stand in for the other. It also covers only data written after it takes effect, so anything written earlier is not protected by it. During the beta, talk to your Anthropic account team before you register a customer's key.